**Finding the endpoints in each client**

Autocomplete shows nothing helpful to a developer at a solar installer, who is adding Slack administration for Claude to a TypeScript scheduling app while a colleague prototypes in Python.

Both want the Claude Tag API, which manages Claude Tag in Slack and is in beta for Claude Enterprise organizations only. Each SDK exposes its endpoints under a namespace spelled in that language's style:

```
Python      client.beta.organization.claude_tag
TypeScript  client.beta.organization.claudeTag
C#, Go      client.Beta.Organization.ClaudeTag
Java        client.beta().organization().claudeTag()
PHP         $client->beta->organization->claudeTag
Rust        client.beta().organization().claude_tag()
```

From a terminal, the `ant` CLI offers the same endpoints under `ant beta:organization:claude-tag`.

Neither developer has to set version headers. The SDK and the CLI both send `anthropic-version` and `anthropic-beta` automatically, which matters because a request without the beta header returns `404`.